**Switching off fast mode in Claude Code**

To turn fast mode off in Claude Code every time `claude` runs, add an entry under the `env` key of a settings file such as `~/.claude/settings.json`. Claude Code reads these entries directly from the file, however it was launched. The entry that disables fast mode is `CLAUDE_CODE_DISABLE_FAST_MODE`, assigned the value `1`.

```json
{
  "env": {
    "CLAUDE_CODE_DISABLE_FAST_MODE": "1"
  }
}
```